**The Google managed URL has `/models/` in it. When I count Claude tokens there, do I put `claude-opus-5-5` after that segment?**

No. When you count tokens on Google Cloud (Google managed), the model segment of the URL holds `count-tokens:rawPredict`, and the model that you are counting for is named in the request body. The URL looks like this:

```
https://aiplatform.googleapis.com/v1/projects/$ANTHROPIC_VERTEX_PROJECT_ID/locations/global/publishers/anthropic/models/count-tokens:rawPredict
```

The body then identifies the model with the `model` field:

```json
{
  "anthropic_version": "2026-10-21",
  "model": "claude-opus-5-5",
  "messages": [{"role": "user", "content": "Hello, world"}]
}
```

Claude's Token Count API reads `"model": "claude-opus-5-5"` from that JSON, alongside the API version and your messages, and counts the input tokens without creating a Message.